`BetaManagedAgentsAgentEvaluatedPermissionAsk` covers two situations in Claude Managed Agents: a tool call under `always_ask`, and a tool call under `auto` for which no determination was reached. In both, the call is paused until the client decides. With the Anthropic Go SDK (beta), one comparison against the streamed event's `EvaluatedPermission` field catches either case, so the code needs no separate branch for `auto`.

```go
current := stream.Current()
if current.EvaluatedPermission == anthropic.BetaManagedAgentsAgentEvaluatedPermissionAsk {
    // paused: send an allow or deny confirmation
}
```